**I already use PandaDoc for my contracts. If I add the connector to Claude, I'm guessing I hook up my own PandaDoc account and then work from the chat. Have I got that right?**

Yes. The PandaDoc connector's listing in the Claude Marketplace says to connect your PandaDoc account, and it describes the result as being able to "manage your entire document workflow without leaving the conversation." That is the listing's own claim about scope: once the account is connected, creating, sending and tracking documents for signature is handled from within the Claude conversation. One of its example requests is asking Claude to prepare an NDA (non-disclosure agreement) from your existing templates.